Does it matter whether the chart or the question about it comes first in a Claude API message? For models that support vision, such as `claude-sonnet-5-6`, results are best with the chart in front. Putting the question first, or alternating pictures and text, continues to give good performance, so a use case that needs another order can keep it. Long documents behave similarly in text prompts, where they belong before the query. The recommended layout is known as an image-then-text structure.